Context rot is the reason more tokens in a Claude model's context window are not automatically an improvement. The term describes how accuracy and recall degrade as the token count grows. A bigger window does allow longer and more complex prompts, but choosing what goes into the context is just as important as how much space the model offers.